**Decision guide: connected app or scheduled task for a Claude iOS widget?**

A custom Home Screen widget in Claude for iOS (beta on Pro, Max, and Ultra) can get an app's content by using a connected app (a connector) itself, or by receiving content from a scheduled task or a chat.

**How many apps do you need?** A widget can use one connected app. To combine content from several, use a scheduled task. Either way, following the terms of the services that the widget uses is your responsibility, including limits on automated access.

**How is access granted and stopped?** A widget fed by a scheduled task or a chat doesn't ask for access. The task can use most apps connected to Claude, even ones you connect later. Delete the task to stop new content. Deleting the widget removes its content there, though copies may stay in places like the original chat.

**What happens on disconnect?** If you disconnect an app or turn off its connector, a widget that uses it loses its saved data. A task-fed widget loses its data if Claude also listed that app in the widget. The task keeps running, and its last content returns after you reconnect and open the Claude app.

**How do new versions install?** Usually by themselves. A version that changes a widget fed by a task or chat, or that needs more access, shows "Update." Tap it, then tap "Allow" or "Update" in the Claude app.

**Is the app off limits?** Widgets can't use Claude Docs (Google Sheets works), Claude Data, Zapier, Square, Amazon Selling Partner, connectors that start Claude Code sessions, or most finance, health, or fitness apps. Finance, health, or fitness information can still arrive through a connector you add yourself, a website, or an email.